After merging the main branch into her feature branch, Aiko finds conflict markers in four files of a mobile app. She wants Claude's help, but she would rather not compose an explanation of the situation from scratch.

Resolve Merge Conflicts, a command in the Claude Code VS Code extension, writes that request for her. It puts a conflict-resolution request in the prompt box, the field where she types to Claude. The command has a button in two places: the **Editor Toolbar** of a file that has conflicts, and **Merge Changes** in VS Code's Source Control. Aiko clicks either one and finds the request waiting in the prompt box.

The command has no keyboard shortcut, and it requires version 2.1.331 or later of the extension.